Grace administers the laptops in a coding bootcamp's classroom. Some machines have a newer Python tool installed and others have only the standard installer, and she wants to know whether every student can still get the chatbot exercise's packages.

Both groups can. The dependencies of the MCP chatbot project (`cli_project.zip`) in the Claude Academy course "Claude with Google Cloud's Vertex AI" are installed with either UV or pip, and UV is the recommended choice. The `README.md` inside the project gives the detailed instructions; installing dependencies is Step 2, after the Anthropic API key is added to the `.env` file.

The launch command differs too:

```bash
# If using UV (recommended)
uv run main.py

# If using standard Python
python main.py
```